# The Five claude-for-legal Managed-Agent Templates Compared

Anthropic's repository anthropics/claude-for-legal contains five Claude Managed Agent templates, each paired with a vertical plugin. They differ in what they watch and in their leaf workers, the subagents that carry out the task. In every row, the last worker listed is the only one with the `Write` tool.

| Template | Plugin | Watches | Leaf workers |
|---|---|---|---|
| `reg-monitor` | regulatory-legal | Regulatory feeds (Federal Register, agency RSS, TR) | feed-reader, materiality-filter, digest-writer |
| `renewal-watcher` | commercial-legal | Contract repository (Ironclad), for renewal and cancel-by deadlines | repo-reader, deadline-calculator, alert-writer |
| `diligence-grid` | corporate-legal | Virtual data room (Box, Datasite, Intralinks, iManage), for new uploads and batch review | doc-reader, extractor, normalizer, grid-writer |
| `launch-radar` | product-legal | Product roadmap or launch tracker (Jira, Linear, Asana), for launches needing legal review | tracker-reader, risk-classifier, memo-writer |
| `docket-watcher` | litigation-legal | Court dockets (Trellis, CourtListener), for new filings, deadlines and deliverables | docket-reader, deadline-mapper, tracker-writer |

Four templates use three leaf workers, while `diligence-grid` uses four.

Each template also has a steering event, the instruction sent to direct its session. Listed in the same order as the table:

```
Check feeds as-of <date>, materiality: <threshold>
Scan renewals <X>–<Y> days out, flag playbook deviations
Review folder <path> against schema <schema-id>
Scan tracker for launches in next <N> weeks
Watch docket <case-id> in <court>, matter <matter-id>
```

The placeholders show how each agent is scoped. `reg-monitor` takes a date and a materiality threshold, `renewal-watcher` a range of days, and `launch-radar` a number of weeks. `diligence-grid` is pointed at a folder and a schema, and `docket-watcher` needs a case, a court and a matter.